**Decision guide: which policy governs a Claude Code session that has a `policyHelper`?**

A `policyHelper` is an administrator-deployed executable that prints managed settings as JSON when Claude Code starts. Work through these questions in order to find out which policy applies.

**Do server-managed settings deliver the policy at launch?** They then take precedence over the helper's source, and the helper doesn't run. Should a later settings fetch report them removed, the helper runs at that moment and its output governs the rest of the session. A failure of that run ends the session with the same message as a failed startup run.

**Is the `policyHelper` value invalid?** A bare path string is one example, and a `timeoutMs` under the minimum of `1000` is another. Claude Code reports a dropped entry, runs no helper and starts on the remaining managed settings.

**Did the startup run fail?** No session starts. Claude Code prints the reason and refuses, by design.

**Did the helper exit `0` with no `managedSettings` key in its output?** It contributes nothing, no error appears, and the other sources apply as usual.

**Did it emit `managedSettings`?** That object is the managed settings source for the run. Cross-source keys (those Claude Code normally reads from every admin source) come from it, settings from an embedding host are not merged, and the MDM, file and HKCU sources are ignored. Some keys are exceptions, including these:

- `forceRemoteSettingsRefresh` is checked before the helper runs and is read from any admin source.
- `enforceAnthropicSignIn` comes from the MDM policy or managed settings file.
- `inferenceIdpOidc` and its gateway address come from the MDM policy or managed settings file that names the helper.